A price shown on a plan comparison screen in a Claude-built prototype may be a guess. Claude does not necessarily have every fact about a product, and where something like actual pricing is unknown it might either ask a question or fill the gap with an assumption. For that reason, anyone using Claude Design should always go over the design and verify its details ahead of sharing it.